"We buy everything through AWS. Can the agent still run its commands on our machines?" The question comes from the infrastructure lead at a firm whose software analyzes drone photos of farmland. One team there calls Anthropic directly, and another works through the company's AWS setup.

Both teams can use self-hosted workers, the processes that claim Claude Managed Agents sessions and run their tool calls on your own hosts. The workers are offered through the Managed Agents API on two platforms, the Claude API and Claude Platform on AWS. The status is beta on both, and it covers all models that Managed Agents supports, such as `claude-opus-5-5` and `claude-sonnet-4-6`.

The choice between the two platforms therefore doesn't depend on availability or maturity of this feature. On either one, the team plans for a beta dependency and for the required beta header `managed-agents-2026-04-01`.